Adding `anthropic-dangerous-direct-browser-access: true`, the header the Claude API demands on direct browser requests, doesn't unlock browser access in every organization. Some settings at the organization or workspace level block those requests with or without it, and nothing you can change in the Claude Console overrides that. The settings with this effect include HIPAA readiness and legacy zero data retention, also written Legacy ZDR.